**Knowing when an outside invitee can open an artifact**

Once a person outside the organization signs in with a verified account and accepts an artifact invitation, that person can open the artifact. The Claude Compliance API logs this moment in the organization of the artifact's owner, where `GET /v1/compliance/activities` returns it as `claude_artifact_invite_accepted`. To learn who accepted, read `invitee_user_id`. The artifact and the invitation are given by `claude_artifact_id` and `claude_artifact_invite_id`. `invitee_email` holds the invited address, replaced by a placeholder ending in `@accepted-by-link.invalid` when an account with another address accepted.